**The Fast mode switch in Claude Code on the web**

The Fast mode switch is a control in the composer's model menu in Claude Code on the web cloud sessions. It was added in Claude Code 2.1.281 (September 23, 2026). The switch is shown only when two conditions both hold: your plan includes fast mode, and the selected model supports it.